**The `results/<timestamp>/` directory in Claude Code plugin evals**

`results/<timestamp>/` is the folder that `claude plugin eval`, Claude Code's command for scoring a plugin against test cases, creates inside the eval directory on every run that has at least one case. It holds two files: `aggregate-result.json` and `report.html`. Its location depends on how you named the target. When you point the command at a path, the folder ends up under the plugin. When you pass a plugin by name, the folder is created under your current directory instead.